**I like minimal key policies. The encryption context condition in the Claude CMEK policy for AWS KMS looks optional, so can I drop it?**

It isn't optional. If you remove the `kms:EncryptionContext:anthropic:org_uuid` condition, verification of your customer-managed encryption key (CMEK) in Claude fails. The condition belongs on the statement that allows Anthropic's IAM role `kms:Encrypt` and `kms:Decrypt`:

```json
"Condition": {
  "StringEquals": {
    "kms:EncryptionContext:anthropic:org_uuid": ["<ORGANIZATION_UUID>"]
  }
}
```

Swap `<ORGANIZATION_UUID>` for your Anthropic organization ID, written as the UUID with no `org_` prefix. The separate statement that allows `kms:DescribeKey` carries no condition.